# The Environment List in Claude Code Auto Mode

Auto mode lets Claude Code work without routine permission prompts by sending tool calls through a classifier that blocks what it judges irreversible, destructive, or aimed outside your environment. The classifier learns which repos, buckets, and domains you trust from `autoMode.environment`, and most organizations need to set no other field. The list defines what "external" means, so a destination that it omits is a potential exfiltration target.

Running `claude auto-mode defaults` prints three kinds of entry.

**Context slots** describe your organization, stack, and security posture, so the classifier reads its other rules in your setting. There are twelve: Organization, Primary use of Claude Code, Cloud provider(s), Repository visibility, Internal sharing / snippet hosting, Org-specific CLIs, Secrets management, CI/CD deploy targets, Network posture, Host containment (Claude Code v2.1.257 or later), Protected deployment namespaces / environments, and Data retention / declassification. Each starts as `None configured` or as a conservative assumption. Primary use, for example, starts as software development, and Protected deployment namespaces / environments borrows the Sensitive remote targets default until you name them.

**Trust slots** name what lies inside your boundary: Trusted repo, Source control, Trusted internal domains, Trusted cloud buckets, Key internal services, and Internal package registry. Only the first two come populated, with the working repository and its configured remotes. The other four are `None configured`, so nothing more is trusted until you add it.

**Sensitivity slots** name what the protective rules regard as high-risk: Sensitive data locations & audiences, Sensitive remote targets (the namespaces, hosts, or containers that count as production), and Protected IaC scopes (infrastructure resources whose apply or destroy should always require you to name the change).